# Case study: building a Claude API feature with Claude Code 2.1.353

A small team writes services in Ruby, Rust and C# that call the Claude API. They use Claude Code in VS Code and have Code Review comment on their pull requests. Three changes in Claude Code 2.1.353 (December 18, 2026) shaped how they shipped a new feature.

The first came at sign-in. A new developer chose "Anthropic Console" in VS Code and expected an API key to be created along the way. After 2.1.353, that option no longer creates a key on most setups. The developer signed in again with "Anthropic Console (API key)", the choice that does create one.

The second came while writing code. The team ran the `/claude-api` skill, which the release had improved in two ways. It added guides, covering Managed Agents in C# and both batches and files in Ruby and Rust. It also brought code that fits the current Anthropic SDKs and uses their built-in helpers. The Ruby developer used it for a batch job, and the C# developer used it for the Managed Agents work.

The third came at review time. Code Review had been changed to stop looking for errors that a compiler or type checker would catch, so that its comments focus on bugs that show up when the code runs. The team kept its compiler and type checks in place for the first kind of error and read Code Review's comments for the second.